Prophecy DataGPT is a plugin for Claude that appears in the Claude marketplace. Prophecy, the company behind it, describes the plugin with the line "Governed data work for business teams, right in Claude." Its listing pairs the user's business context with Prophecy's governed data work, and it says the answers are ones that users can check and rerun inside Claude.